A startup's head of legal learns that the company wants its first hire in a country where it has no presence. Meanwhile, managers keep messaging her short questions about overtime and pay rules.

Anthropic's Claude for Legal handles both in the `employment-legal` plugin. International Expansion Planner kicks off planning for a new country, weighing an EOR (employer of record) against setting up an entity, and starts the outside-counsel briefing:

```
/employment-legal:expansion-kickoff
```

For the messages, Wage & Hour Q&A gives jurisdiction-aware employment answers aimed at the "quick question" channel:

```
/employment-legal:wage-hour-qa
```

One agent begins a long project and the other serves fast everyday queries. In both cases the output is a draft for attorney review, so she checks an answer before passing it to a manager.